A team lead at a museum's digital department prefers to build on generally available APIs rather than betas. Her Java application needs uploaded files and Skills, and a later phase calls for Claude to work with a computer and a browser. She has to choose a minimum SDK version.

For the Anthropic Java SDK, the relevant release is 2.56.0 (2026-08-19). It reflected the Files API and the Skills API becoming generally available (GA), and it added the computer use and browser use toolsets.

She sets 2.56.0 as the floor for both phases. The GA services are `client.files()` and `client.skills()`. The beta services, `client.beta().files()` and `client.beta().skills()`, were a separate step: they moved to the GA response shapes later, in version 2.59.0 (2026-08-27).